Before offering a dental nurse an extra shift, a practice manager wants three things in front of her: how much leave the nurse has left, what the rules on working hours say, and who else works in that part of the clinic.

The early-access Planday integration for Claude has a pair of tools for each subject. Absence is covered by `list_absence_accounts` and `list_absence_policies`, in line with the integration's ability to check live leave balances and review policies. Working-time rules are covered by `list_working_time_rules` and `get_working_time_rule`. Staff lookups use `list_employees` and `list_departments`. These six are among the 12 tools that the integration provides. The practice manager can raise all three questions with Claude in natural conversation once her Planday account is connected.